Each question sent to an appliance-repair assistant is preceded by the same 100,000-token parts catalog, and the developer sees that catalog billed in full on every call to Claude Sonnet 4.6.

Prompt caching has its own rates for this pattern: a price for writing content to the cache and a much lower one for reading it back. On Claude Sonnet 4.6, a 5-minute cache write costs $3.75 per million tokens (MTok), a 1-hour cache write costs $6 / MTok, and a cache read costs $0.30 / MTok, which is 10% of the model's $3 base input price.

For this catalog, plain input costs $0.30 per call. Writing it costs $0.375 for five minutes or $0.60 for an hour, and each read costs $0.03. These figures belong to Claude Sonnet 4.6; the cache read percentage differs on other models.